**Tool rebuilds and message edits under preserved thinking**

Rebuilding the tools and editing an earlier message are two mid-conversation changes to avoid on Claude models with preserved thinking. Either one invalidates every thinking block positioned after the change; thinking blocks are the thinking content that the Claude API returns inside assistant turns. The affected request can get a 400 error. Keeping the history append-only, so that new turns are added and old ones stay as they were, avoids the message edits.